**Decision guide: is the complaint about speed or about accuracy?**

"The Claude feature isn't good enough" can mean different things. Match the complaint to a starting point.

| Situation | Start with |
|---|---|
| The app is slow and nobody knows which calls are responsible | `/claude-api latency-optimize` in Claude Code |
| The team wants to study a worked latency eval before designing its own | The Claude Cookbook latency notebook |
| Answers arrive quickly but contain invented claims | Hallucination reduction techniques |

**Slow app, unknown cause.** Latency is the time a model takes to process a prompt and generate an output. Model size, prompt complexity and underlying infrastructure can all influence it, so guessing is unreliable. The Claude API skill provides `/claude-api latency-optimize`, which you run inside Claude Code to measure where your own application waits for the Claude API.

**A worked example is needed.** An eval is a test that scores a system's behavior in a repeatable way. The notebook called "latency optimization on the Claude API" is part of the Claude Cookbook, can be run directly, and builds a latency eval for a sample agent. Find it at https://platform.claude.com/cookbook/latency-optimization-latency-optimization. The difference from the command is the subject: the notebook works on a sample agent, while the command examines your application.

**Fast but wrong.** A hallucination is output stated as fact that is false or unsupported. Three techniques minimize hallucinations in Claude's outputs: allow Claude to express uncertainty, ground its responses in direct quotes, and verify claims with citations.

**Both problems at once.** Fix accuracy first. It is always better to engineer a prompt that works well before applying latency reduction strategies.